**How do I see what a specific role in my organization is allowed to do through the Claude Compliance API?**

Call the List Compliance Role Permissions endpoint. It is a `GET` request to this path:

```
GET /v1/compliance/organizations/{org_uuid}/roles/{role_id}/permissions
```

Two path parameters tell the API which role you mean. The first, `org_uuid`, identifies the organization, and the second, `role_id`, identifies the role inside that organization. What comes back is a list of the permissions that the role grants. Both identifiers go directly into the URL path, with the organization first and the role nested beneath it under `/roles/`, and `/permissions` at the end.